A Next.js app that embeds Zoom video has to make sure the Zoom Video SDK for web runs client-side, because the SDK requires it. According to the framework-integrations guide in the partner-built Zoom plugin from Anthropic's knowledge-work-plugins repository, there are two ways to meet that requirement in Next.js. One is to place the `'use client'` directive at the top of the component file. The other is to use `dynamic(..., { ssr: false })`.